**Will our own internal Claude usage survive this setting, and can we roll back?**

*Our operator service account also runs jobs that we pay for ourselves, and it manages user profiles. I'm hesitant to enable **Disable operator-only tokenless authentication**.*

Both keep working. In Linked billing, part of the Claude Platform OAuth beta, the setting removes one ability: the operator service account can no longer bill a linked customer without that customer's access token. Managing user profiles is still allowed, and so is sending requests that you pay for.

Rollback uses the same switch, found under the operator service account on the app's **Client authentication** tab in the Claude Console. Turn it off and the default, operator-only authentication, returns. The setting's API name is `disable_operator_only_auth`.